**Where is the "AI-assisted draft" tag supposed to go when the client-letter skill drafts something? Should the client see it?**

The client should never see it. In the legal-clinic plugin of anthropics/claude-for-legal, the `client-letter` skill attaches this review label to its drafts:

```
[AI-ASSISTED DRAFT — requires review per plugin config supervision step]
```

The label is a note addressed to the student and is not part of the letter body. It belongs above the rendered template, or in a header that the student deletes before sending, and never inside the fenced letter content. The skill is blunt about the stakes: "If it ends up in the client-facing copy, the skill has failed." Each template carries a reminder to strip the label before sending.